**Q: Mapping fixed, full sync done. What about the leftover seats with the wrong emails, and the personal accounts that some staff made by accident?**

Both cleanups go through Claude's Support team. After a Ping Identity SSO/SCIM email mismatch on an Enterprise plan or Console organization, two kinds of leftovers can remain. Rogue free accounts are free personal Claude accounts that people created inadvertently if organization creation wasn't restricted before the fix; ask Support to remove them. Ghost accounts are seats provisioned under the wrong email; ask Support to deprovision them. If ghost accounts occupy all your contracted seats, new logins will fail, which also calls for Support. Once the ghost accounts are gone, affected people may need to be re-invited or re-provisioned.